We've got a bunch of small partner revenue tags in Tres Finance, some with just a handful of transactions. Does the ERP rule skill make a dedicated rule for each partner?

Not by default. Under the consolidation principles of the tres-erp-rule-suggestions skill in the TRES Finance plugin for Claude Code, revenue or partner tags with few transactions, defined as fewer than 50, should be grouped into a generic income account. Claude suggests that catch-all when it designs the rule set. The exception is your preference: if you want dedicated rules for those low-volume tags, the skill allows them.